The comps-analysis skill in the market-researcher plugin of Anthropic's financial-services repository requires a cell comment on every hard-coded input, meaning any number typed in rather than calculated. For sourced data, the comment cites exactly where the figure came from, as in "Q4 2024 10-K filing, page 42, line item 'Total Revenue'". For an assumption, it explains the reasoning. Hyperlinks to the SEC filing, data source or report are added when possible. The skill's stated reason is that this enables audit trails, data verification, assumption transparency and future updates.